**Five mistaken beliefs about securing a browser toolset session**

The browser toolset is a beta class in Anthropic's Python and TypeScript SDKs that lets Claude operate a browser through a driver you supply.

*"The URL policy limits everywhere the browser goes."* The policy inspects the URL of a `navigate` call only. Clicked links, form submissions, redirects, and an allowed page's images and scripts aren't passed to it. Container egress rules should block the hosts it would refuse. A driver that intercepts requests can check them as well, although a Playwright `context.route` hook misses WebSocket handshakes, service-worker requests and redirect hops.

*"With interception in place, network rules are redundant."* Interception doesn't observe every request the browser sends, and the URL policy has no knowledge of where a name resolves. An egress policy enforced by the container's network closes both gaps.

*"Our cloud firewall shields localhost."* A cloud firewall or a Kubernetes NetworkPolicy is enforced outside the browser's container and can't see loopback within it. Relying on such rules alone leaves every loopback listener reachable from a page, including a DevTools port, which lists open tabs and the address controlling each.

*"No configuration error means uploads and downloads are separate."* The file policy, which confines uploads and downloads, does raise an error when the download directory equals, contains or sits inside an upload root. A symlink can escape that check, so verify the layout yourself.

*"Once a download finishes, the agent can process it."* A person decides first whether the file is read into the conversation or run. Other tools Claude can call, a shell or a file tool for instance, should have no access to the download directory.